The `skills/` directory of the Brand Voice plugin, built by Tribe AI for Claude Cowork, contains three skills. `discover-brand` handles discovery orchestration, `brand-voice-enforcement` handles enforcement orchestration, and `guideline-generation` handles generation orchestration. Every skill folder has the same two parts, a `SKILL.md` file and a `references/` folder.

```
└── skills/
    ├── discover-brand/
    │   ├── SKILL.md
    │   └── references/
    ├── brand-voice-enforcement/
    │   ├── SKILL.md
    │   └── references/
    └── guideline-generation/
        ├── SKILL.md
        └── references/
```